Each time Oskar starts Claude Code, it shows a settings error. He continues past it and works as usual, but none of the company's automatic checks fire anymore, including ones that worked the day before.

His administrator had edited the hooks in the Enterprise Admin Console, the commands that Claude Code 2.1.336 or later runs on developers' computers. If a `PreToolUse` hook has a value that Claude Code can't read, Claude Code loads none of the organization's hooks. It shows the developer a settings error at each start, and the developer can continue without the hooks.

The administrator needs to correct the value and click **Save changes**. Since this organization has a parent organization, future hooks should be tried in one group's policy first, under **Organization settings > People > Permission policies**, before going to everyone.